The Bundle endpoints of the Claude Tag API cover five operations: list, get, update, attach and detach. A Bundle is a named set of access that Claude uses in Slack channels or workspaces. In the Python SDK, the methods sit under `client.beta.organization.claude_tag.bundles` as `list`, `retrieve`, `update`, `targets.create` and `targets.delete`. The API is in beta and available only to Claude Enterprise organizations.